A contractor inherits a Python agent that audits product listings and is asked to stop its history from ballooning. He wants to know the least he must configure and what can wait.

The feature is SDK-based context compaction, which summarizes and clears the history at a token threshold. It is set through `compaction_control` on `client.beta.messages.tool_runner` in the Anthropic Python SDK (0.74.1 or later). The parameter has four fields, and only one is required:

- `enabled` (required) is a Boolean that turns compaction on or off.
- `context_token_threshold` (optional) is the token count that triggers compaction, 100,000 by default.
- `model` (optional) picks the summarization model and defaults to the main model.
- `summary_prompt` (optional) is a custom prompt for generating summaries.

The minimum is therefore `compaction_control={"enabled": True}`. This approach fits older models or a cheaper summarizer; for Opus 4.6, server-side compaction is recommended instead.